A sound designer at an audiobook studio owns a claude.ai project with a thread connected to her own computer. The studio's developer tries to remove the project after the title ships, and afterward every session and attachment is still there.

The call was Delete project in the Compliance API, made with a Claude Enterprise Compliance Access Key that has `delete:compliance_user_data`. The project is in the new projects experience, and the response was 409 Conflict. That status comes back when a project has a session that blocks the delete. The session of a thread connected to the project owner's computer is one example of such a session, not the only kind.

With this 409, nothing is deleted, not even the sessions that weren't blocking. The developer's tool should report the project as fully intact and flag it for a person to review.